**Q: Everything is async, yet my self-hosted tool calls execute strictly one after another. Bug?**

That is the default. The self-hosted environment runner in the Anthropic Python SDK, the beta, async-only API that runs a managed agent's tools on your own machine, executes tool calls one at a time unless you tell it otherwise.

To change this, pass a higher `max_concurrent_calls`, or `None` to remove the limit. The setting makes calls that belong to different session threads run concurrently. It comes with a condition: once you raise it, your tools must be safe to call concurrently, so review your custom tools with that in mind before increasing the value.